Twenty days before retaking the bar, Kwame asks what each week should look like and whether he should pull an all-nighter on the final evening.

For exams less than four weeks away, the study-plan skill in the Law Student plugin of Anthropic's claude-for-legal repository uses cram mode, which sets a specific rhythm. Blocks of MBE questions run every day, since the skill says volume matters at this stage. Essay practice comes every other day, and one simulated exam is scheduled per week. The all-nighter is off the table. Cram mode calls for sleep and a taper, meaning reduced study, over the last 2-3 days, and it tells Claude not to schedule hard drilling the day before the exam. According to the skill, students who cram through the night before score worse.